**Typed my email at claude.ai and hit "Continue with email". How do I actually get in now?**

Check your inbox. When you create a new Claude account with an email address, a login link is emailed to you, and using that link gives you access to the account. The other route works differently: someone who clicks "Continue with Google" follows the Google prompts to reach their new Claude account.

Either path ends in the same place. Once you are in, you can use the free version of Claude, or you can subscribe to the paid Pro plan for individuals by clicking your initials or name in the lower left corner, selecting "Settings", and opening Billing.